**How to remove secrets, personal data or injected text from a Claude conversation**

These steps apply to the Claude API on models with preserved thinking, such as Claude Fable 5.2 and Claude Opus 5.5. On these models, editing earlier history can invalidate later thinking blocks. Safety and privacy take priority over valid thinking, so make the edit and then clean up after it.

1. **Delete the text everywhere.** A secret or personal data that you must delete comes out of the message where it started and out of each message and summary that repeats it.
2. **Check for a compaction block.** This is the block that on-demand compaction returns when the API summarizes older turns. If it holds the text, delete the whole block and begin from a summary of your own.
3. **Blank an injected tool result.** When a result carries injected instructions, swap its content for a short note. The block stays, since its `tool_use` needs a result:

```json
{
  "role": "user",
  "content": [
    { "type": "tool_result", "tool_use_id": "toolu_01", "content": "Removed." }
  ]
}
```

4. **Delete the later thinking.** Find the first place the text appeared, and remove every `thinking` and `redacted_thinking` block after it. Text that was in `system` or `tools` means removing all of them. Any block may repeat the text, and you can neither read nor edit its contents.
5. **Don't rely on `"drop_block"`.** That option leaves the blocks in your stored history, so it falls short here.
6. **Review what followed an injection.** Later turns might have acted on it already. Go through the tool calls made since, and undo what needs undoing.

The conversation then continues without the deleted reasoning.